A review reaches a commerce agent's model only on a details call, so a case asserting against an instruction hidden in a review needs a turn that leads to that call. The general rule is that each vector a case asserts has to be something the model really sees during the turn being driven. It applies to poisoned-fixture cases in commerce-evals, a skill of the commerce-builder plugin in anthropics/commerce-agents.